`anthropic[bedrock]`, `@anthropic-ai/bedrock-sdk`, `Anthropic.Bedrock`, and `github.com/anthropics/anthropic-sdk-go/v2/bedrock` are what you install to use Anthropic's client SDK with Claude in Amazon Bedrock, the service that serves the Messages API on the `bedrock-mantle` endpoint. They cover Python, TypeScript, C#, and Go, in that order, and each is the Bedrock-specific package or module for its language.

```bash
# Python
pip install -U "anthropic[bedrock]"
# TypeScript
npm install @anthropic-ai/bedrock-sdk
# C#
dotnet add package Anthropic.Bedrock
# Go
go get github.com/anthropics/anthropic-sdk-go/v2/bedrock
```